**Seeing the approach before a big rewrite begins**

Henrik has to split a sprawling payments module into smaller pieces. Last time he handed off something this large, he disliked the structure only after dozens of files had changed. His workaround is to open every request with "don't touch anything yet, just tell me what you would do."

The Plan permission mode in Claude Code Desktop, the Code tab of the Claude desktop app, is meant for this. Permission modes set how much Claude can do without asking for approval, and in Plan, Claude proposes an approach before starting the work. That is useful before a large refactor, because Henrik can read the proposal and object while it is still only a proposal. The permission mode sits in the row under the prompt box. The Code tab needs a Pro, Max, Ultra, Team, or Enterprise subscription.